**I'm guessing get_content in the Claude Academy connector pulls the full text of anything on the site, quizzes included. Is that how it works?**

No, there are exceptions. The `get_content` tool in the Claude Academy connector returns the text of one item from Anthropic's learning site, but quizzes and members-only lessons do not return their full text. Courses are also handled in their own way: for a course, `get_content` returns the course's summary, its objectives, and its lesson list. So calling it on a tutorial yields that tutorial's text, calling it on a course yields an overview with the lessons listed, and calling it on a quiz or a members-only lesson does not yield the complete content.